**Q: My main request runs in fast mode, so I assumed any fallback would be fast too. Right?**

Only under two conditions. With the `server-side-fallback-2026-07-01` beta header on the Claude Messages API, each `fallbacks` entry has an optional `speed`, the inference speed mode for that attempt: `"standard"` or `"fast"`. If you leave it out, the attempt runs at `fast` only when the request sets `speed` to `fast` and your organization can use fast mode on the fallback model. Otherwise it runs at `standard`. Setting the field to `null` also gives `standard` speed:

```json
{
  "speed": "fast",
  "fallbacks": [{"model": "<substitute model>", "speed": null}]
}
```